Once a vulnerability finding has been confirmed, it can be converted into a fix delivered as a `.patch` file, and Claude can apply that file and open a pull request with it. Every patch produced this way goes through review by an adversarial panel. In the beta Claude Security plugin for Claude Code, the option that does this work is called Suggest Patches.